A developer making a webinar recorder for Linux wants to know when the host role changes or someone becomes co-host, since host or co-host status is one route to raw data access in the Zoom Meeting SDK. The Zoom plugin's Meeting SDK Linux reference (anthropics/knowledge-work-plugins) shows `MeetingParticipantsCtrlEventListener`, which implements `IMeetingParticipantsCtrlEvent` from `meeting_service_components/meeting_participants_ctrl_interface.h`. Its constructor takes a host callback and a co-host callback.

```cpp
void onUserJoin(IList<unsigned int>* lstUserID, const zchar_t* strUserList) override {}
void onUserLeft(IList<unsigned int>* lstUserID, const zchar_t* strUserList) override {}
void onHostChangeNotification(unsigned int userId) override {
    if (onIsHost) onIsHost();
}
void onCoHostChangeNotification(unsigned int userId, bool isCoHost) override {
    if (isCoHost && onIsCoHost) onIsCoHost();
}
void onLowOrRaiseHandStatusChanged(bool bLow, unsigned int userid) override {}
```

The host callback runs from `onHostChangeNotification`, while the co-host callback runs only when `isCoHost` is true. The join, leave and hand-status methods are left empty. She verifies the signatures against her SDK version's headers.